**Q: I thought the Retriever in the Bedrock course notebook just accepted whatever you passed it. Does it check anything?**

It does check. The notebook version of the Python `Retriever` class in Claude Academy's "Claude with Amazon Bedrock" course, which merges vector and BM25 search results, validates its inputs. It raises an error in four cases:

- No indexes are provided.
- The query text isn't a string.
- `k` is not positive.
- `k_rrf` is negative.

The last three apply to the parameters of the search method:

```python
def search(self, query_text, k=1, k_rrf=60):
```

The two numeric checks differ slightly. A `k` of zero counts as non-positive and raises an error, whereas the check on `k_rrf`, the Reciprocal Rank Fusion constant, targets negative values.